**The cursor values from the Compliance API look like they have structure. Can I decode one, or tweak it to jump to a spot I want?**

Don't. Both cursors (returned as `first_id` and `last_id`) and page tokens (returned as `next_page`) are opaque strings, meaning their contents are not meant for your code to interpret. Send each one back exactly as you received it.

The internal format is not stable, and parsing logic will break without notice. If the goal is to read a particular period of the Activity Feed, use its time filters, such as `created_at.gte` and `created_at.lt`, which are built for selecting a window.